Both `token_wo` and `secret_value_wo` belong to the write-only secret arguments of `anthropic_beta_vault_credential` in the Anthropic Terraform provider (beta). Terraform delivers their values to the API and leaves them out of state and plans. A variable that feeds one of these arguments should be declared as ephemeral:

```hcl
variable "vault_token" {
  ephemeral = true
}
```